To have a plugin load in each @Claude session covered by a given policy bundle, an administrator attaches the plugin to that bundle, which is called an identity profile. Wherever the profile applies to a session, its attached plugins load there too. This behavior is documented by the `config-guide` skill of `claude-tag-troubleshoot`, a Claude Code plugin in the GitHub repository `anthropics/claude-tag-plugins` that helps with setting up and debugging the @Claude chat agent.